**Ruling on the `_dump_str` control-character bug**

The run1-toml difference report, from Anthropic's code-migration-kit-with-claude-code, addressed whether a TypeScript port should fix a bug in toml 0.10.2's `_dump_str`, which corrupts embedded control characters and crashes on leading ones. Its ruling was "reproduce exactly, don't adopt the correction". The final parity gate compares the port against the Python original, so a "corrected" port turns every control-character scenario into noise that masks real translation errors. The report still held that the correction is right on the merits, and it placed the fix in a flagged post-parity patch.